**Decision guide: does Reddit Ads by Markifact cover the job?**

An advertiser considering Reddit Ads by Markifact, a plugin in the Claude marketplace for creating, managing and reporting on Reddit Ads in Claude, can check the planned work against what Markifact's listing claims. The listing credits the work to Markifact's Reddit Ads MCP, the part of the plugin that carries out the advertising tasks.

**Does the job involve new advertising?** Markifact says its Reddit Ads MCP builds at three levels: campaigns, ad groups and ads.

**Which ad format is needed?** Text, carousel, video and image ads are the formats that Markifact names. A plan using any of those four falls within the stated scope.

**How will the ads reach people?** If the plan selects by keyword, by interest or by community, it matches the targeting that Markifact lists.

**Is the task upkeep instead of creation?** Markifact's description includes managing audiences and budgets.

**Is the goal to review results?** Pulling reports is also among the functions that Markifact claims for the Reddit Ads MCP.

**Who will approve the changes?** Each change that the plugin makes waits for the user's approval, so someone has to be available to give it. Take an advertiser who wants a video ad built in a new ad group, aimed at chosen communities, with a revised budget. All of those tasks appear in Markifact's description, and every one of the resulting changes is held until that advertiser approves it.